After three months of work, Yuki has a recipe-scaling plugin ready and a Pro plan, but she can't tell where to hand it in so that it appears in Anthropic's directory, the catalog people browse inside Claude.

Submissions go through the developer portal at claude.ai/directory/manage, which is also where she will maintain the listing later. The steps are:

1. In the portal, select **Submit new**.
2. Under **What would you like to submit?**, choose **Plugin bundle** or **MCP connector**.
3. Work through the pre-submission checklist and then the submit page for that kind.

Yuki has a plugin folder, so she picks **Plugin bundle** and follows the plugin pre-submission checklist, then the instructions for submitting a plugin. Someone listing a remote MCP server would pick **MCP connector** and use the connector checklist and the connector submit page.